**Q: I asked the Claude Enterprise cost report for a month of data and only got seven days back. What did I miss?**

You hit the default page size. In `GET /v1/organizations/analytics/cost_report`, the legacy cost report for Claude Enterprise organizations (API key with `read:analytics` scope), `bucket_width` sets how long each time bucket is: `1d` (the default), `1h` or `1m`. The `limit` parameter, with a minimum of 1, caps the number of buckets per page, and its default and maximum depend on the width:

- `1d`: default 7, max 31
- `1h`: default 24, max 168
- `1m`: default 60, max 256

With neither parameter set, you get daily buckets, seven to a page. Setting `limit=31` fits a month of daily buckets on one page.